**Python + Playwright: how do I block off-list requests in my Claude browser driver?**

Add a request hook to your driver class for the Anthropic Python SDK's browser toolset (beta), and register it on the Playwright browser context with `context.route("**/*", self._guard)`. Playwright then calls the method before requests go out:

```python
class MyBrowser(BetaAbstractBrowserToolset20260801):
    ...

    def _guard(self, route):
        if not is_allowed(route.request.url):
            return route.abort("blockedbyclient")
        route.continue_()
```

Here `is_allowed` is your own function that takes a URL string and returns `True` when the URL is permitted. It should be the one your `url_policy` already uses for `navigate` calls. A refused request is aborted with `"blockedbyclient"`, and everything else proceeds through `route.continue_()`. This hook misses WebSocket handshakes, service-worker requests and redirect hops, so those need separate handling.